`anthropics/anthropic` is the only official Anthropic Terraform provider, currently in beta. Any other address with a similar name should be rejected. The reason is how Terraform providers work: a provider runs with the user's credentials, so a look-alike would run with them too. The `source` line in `required_providers` should read exactly:

```hcl
source = "anthropics/anthropic"
```